A museum's finance director is the Primary Owner of its Claude Team organization. He would like staff to send their access questions to the facilities coordinator, but he hesitates, worried that naming her would hand over ownership of the account or give her control over its settings.

The internal help contact avoids that worry. It is the person or team inside an organization whom members contact about access, seats, and features the organization manages, and it is available on Claude Team and Enterprise plans. Setting it doesn't change who the Primary Owner is, and it doesn't change anyone's role or permissions. The director stays Primary Owner, and the coordinator keeps exactly the role she had. What changes is what members see: her email appears in Settings > Account instead of his name and email. A Primary Owner or Owner sets it in the Internal help contact section.